Enterprise Frontier Safeguards (EFS), a beta Zero Data Retention offering from Anthropic, is obtained in three steps. First, check the Programs page in the Claude Console, and apply if **Enterprise Frontier Safeguards** is not shown there. Second, after Anthropic confirms that the organization is eligible, an Organization Admin accepts the terms from that Programs page. Third, follow the EFS setup guide for the platform in use. Amazon Bedrock and Claude Models on Google Cloud (Google managed) have their own access routes.